**Plugin (Claude Code)**

A plugin is a single installable unit for Claude Code that bundles skills, hooks, subagents, and MCP servers. Skills are `SKILL.md` instruction files, hooks are handlers that run at fixed lifecycle points, subagents are specialized assistants with their own context window, and MCP servers give Claude tools, prompts, or resources. Skills from a plugin are namespaced so that multiple plugins can coexist:

```
plugin-name:skill-name
```